Dividing a last-twelve-months (LTM) figure by a quarterly one puts numerator and denominator on different time periods, a formula error in peer valuation spreadsheets. Three others sit beside it: typing numbers directly into formulas rather than referencing cells, confusing market cap with enterprise value inside a formula, and averaging percentages incorrectly where the median belongs. All four appear among the common mistakes to avoid in the comps-analysis skill of the market-researcher plugin, published in Anthropic's financial-services repository.